A consultant advises two clients on their Claude Code rollouts. Both are on Claude Enterprise plans, and both have asked whether they can give different teams different configurations. She needs to know whether the capability is open to both of them and whether any condition rules one out.

Group-based Claude Code settings, which let Owners assign each group of members its own server-managed settings in place of one organization-wide configuration, are generally available on Enterprise plans. There is one exception: organizations with HIPAA enabled. So her first check for each client is whether HIPAA is enabled on its organization. A client without HIPAA enabled falls within general availability, and an Owner or Primary Owner there can switch to group-based configurations. A client with HIPAA enabled is excluded from it.